On-demand compaction's model list for Claude Models on Google Cloud (Anthropic managed and Google managed) and Microsoft Foundry (hosted on Anthropic) has 17 entries. The feature is a Messages API beta (`compact-2026-09-04`) for summarizing a conversation when the application requests it.

- Claude Fable 5.2, 5.1 and 5
- Claude Mythos 5.2, 5.1 and 5
- Claude Opus 5.6, 5.5, 5, 4.8, 4.7 and 4.6
- Claude Sonnet 5.6, 5.5, 5 and 4.6
- Claude Haiku 5.5